The LF Projects policies, including their antitrust policy, apply to all participants in the Model Context Protocol (MCP) project, because MCP is organized as Model Context Protocol a Series of LF Projects, LLC. Antitrust rules matter here since participants often work for competing organizations. MCP also has an Antitrust Policy of its own, which sets out how meetings and standard-setting discussions are conducted.